Letting Claude choose its own reasoning depth keeps two data handling eligibilities on Claude Platform. HIPAA readiness is one. Zero data retention is the other, and it comes with a caveat: restrictions apply to Covered Models. Not every Claude model offers this per-request reasoning, since availability is limited to select models. The feature with these eligibilities is adaptive thinking.